Hyun-woo sends the same resume to product management, design and research openings. He suspects each audience cares about different things, but he doesn't know which projects to move up and which to trim.

Claude can teach him how to adapt his materials, working from his Skills Portfolio Log. That log is the evidence bank Claude can build during career planning: an Excel workbook of completed projects, skills with proof points and quantified achievements. It records what he has already done, for easy mining when writing applications.

In the same conversation, he asks: "Using my portfolio log, show me how to adapt my resume for PM, design, and research roles. What should I emphasize for each?" Claude shows how the resume changes from role to role and explains what makes each version effective.